Size and range constraints in Claude structured outputs get three different treatments, depending on the type:

* **Numbers:** `minimum`, `maximum`, `multipleOf`, and other numerical constraints return a 400 error.
* **Arrays:** `minItems` works with the values 0 and 1 only. Other array constraints return a 400 error.
* **Strings:** `minLength` and `maxLength` are accepted and left unenforced, so your code has to check lengths.

This applies to JSON outputs and to strict tool use (`strict: true`). Claude 5.5 and earlier models differ in some rules and limits.